The legacy global routing opt-out, which kept an organization's Claude inference in the US, was migrated automatically to workspace data residency settings. Affected workspaces now have `allowed_inference_geos: ["us"]`, which limits the geographies a workspace can use, and `default_inference_geo: "us"`, the fallback when a request names no geography. No code change or other action is needed. Requests made with the workspace's keys keep running on US-based infrastructure, and legacy models, including their pricing, are unaffected by the migration.